Member defaults in a Claude Messages API client toolset (`computer_toolset_20260801` or `browser_toolset_20260801`) apply to any member tool that `configs` doesn't mention. Writing `{}` for the member, or repeating its default value, is equivalent to omitting it. Disabling works differently: the member is removed from the tools Claude receives. Should a call to it still arrive, the application returns an error `tool_result`. The following disables one member and leaves the rest at their defaults:

```json
{
  "type": "browser_toolset_20260801",
  "configs": { "javascript_exec": { "enabled": false } }
}
```